**Will the connection test arrive unsigned?**

In a new Inference hooks setup for a Claude Enterprise organization, no: even the first test that Anthropic sends to the AI security server carries a signature. A server can therefore refuse anything unsigned from the start. The exception is an organization that turned the feature on back when no secret was demanded. Its traffic stays unsigned until an administrator generates one, so tolerate that traffic up to the administrator's confirmation and reject it afterward. What makes the difference is the signing secret, which enabling Inference hooks requires.